Producing listing text for six hundred auction lots is work that splits cleanly, since no lot depends on another. An auction house's developer is considering one model that divides the catalog, hands out pieces and assembles the results.

Claude Fable 5.2 fits the coordinating role: early testers reported good results with it as planner and orchestrator for other models. The helpers it delegates to are called subagents, and delegation can speed up work that runs well in parallel.

The trade-off is spending. Subagents can account for a large part of what a session costs, so before running the full catalog the developer should look up which model the subagents use by default. How much Claude Fable 5.2 actually delegates varies with the harness and the tasks, so the developer should also watch whether it starts more subagents than the job needs.